"View and manage memory" shows your memory exactly how Claude sees it in the legacy memory experience, which a small number of Team and Enterprise organizations still use. The control is in **Settings > Capabilities** in the older Settings layout. In the updated layout, you reach the same view by going to **Settings > Your Claude** and selecting "Manage" next to **Your memory**. What you see there can be copied into a local file as a backup.